Seven tabs and 57 columns make one TRES Finance report the hardest to analyze, so the tres-report-analyzer skill for Claude Code does not ask Claude to study every part in equal depth. Its playbook calls for working from the top down: the Summary tab comes first, and drilling deeper is reserved for failing checks. The report in question is Ledger Reconciliation, whose type code is `RECONCILIATION_LEDGER`.